**Q: I assumed the examples folder in the Zoom plugin's rest-api skill was the safest place to copy Mail API paths from. Is it?**

No. In the Zoom plugin, a partner-built Claude plugin in Anthropic's knowledge-work-plugins repository, the Mail reference file `references/mail.md` says that `../examples/` is for orchestration patterns and shouldn't be used as the canonical source of path names.

For paths, use `references/mail.md` itself. It is meant for endpoint discovery and inventory, and its methods and paths are generated from the `paths` object of the official Zoom API Hub. A sensible split is to confirm the method and path of a Zoom Mail API operation in the reference file, then consult the examples for patterns of combining calls.